# Secret references in the self-hosted Agent Proxy

A credential that an organization adds on claude.ai normally has its value entered on claude.ai. The self-hosted Agent Proxy offers an optional alternative called a secret reference, in which the value stays on the proxy's side. What claude.ai stores is only the text `secret:<id>`. The id is the name of an entry in the proxy's secrets file, and the proxy fetches the real value from whatever source that entry names.

The secrets file is YAML, saved as `secrets.yaml`. Each top-level key is an id. Beneath it, `material` says where the value is, and `allowed_hosts` says where the value may be sent:

```yaml
example-api-token:
  material: file:/etc/agent-proxy/secrets/example-api-token
  allowed_hosts: [api.example.com]
```

With this entry, the credential on claude.ai reads `secret:example-api-token`, and the proxy reads the token from a file on its own VM. In Kubernetes the entry has the same shape, but `material` holds the path where the pod mounts the Secret, such as `file:/etc/agent-proxy-secrets/example-api-token`.

The host list is enforced. The proxy adds the value only to requests bound for a host in that entry's `allowed_hosts`. Any other request that needs the value is refused, so this token travels to `api.example.com` and nowhere else.

Putting a reference to use takes three actions. First, store the value on the proxy's side. Second, describe it with an entry in the secrets file. Third, enter the entry's id on claude.ai in place of the value. For the first action on a VM, you write each `file:` value on the proxy's machine from your own terminal, or you keep the value in a cloud secret manager that the proxy reads.